The Darwinbox MCP server, which connects Claude to the Darwinbox HR platform, carries out every action as the signed-in user. That user's existing Darwinbox role permissions apply throughout. The result, in the words of the plugin's Claude marketplace listing, is that "people only see and change what they already can in Darwinbox." Using Claude therefore adds no visibility or editing rights beyond the person's role.